Untagged usage can still show up in an organization's collector even when Claude Desktop on 3P holds back a user's first message, or the creation of a scheduled task, until a usage tag (beta) is filled in. One such case is a scheduled task that was already set up, which doesn't prompt for the value. The hold on first messages and new scheduled tasks, available in Claude Desktop 19.28495.1 or later, comes from `"chatsAndSessions": "required"` in the tag's `usageTags` entry, and it is not a guarantee.